**PocketSmith Complete Access: an introduction**

PocketSmith Complete Access is a connector listed in the Claude marketplace. It gives Claude full secure access to a person's live PocketSmith data, so that the person can work with their finances in plain language. Its scope covers searching and categorising transactions, tracking budgets, analysing spending trends, forecasting net worth and monitoring cashflow.

The product behind the connector is PocketSmith. In its marketplace listing, the company calls itself a leading personal finance software, trusted by over 380,000 users in 190 countries. It says that it helps "Household CFOs" around the world take control of their money and achieve their financial goals. The features it puts forward are powerful forecasting, multi-currency support and flexible budgeting tools, which it presents as a highly customizable approach to money management.

Connection works through OAuth. In practice this means that the user signs in with PocketSmith at the moment of connecting, and can revoke Claude's access at any time afterwards.

The first group of uses that PocketSmith describes comes under the heading of understanding your money. A connected user can search, filter and categorize transactions by stating what they want in ordinary words. The same user can investigate patterns across all of their accounts and check balances. The connector also lets the user review their categories, their labels and their saved searches.